**Q: Our model router has a "fast mode" flag that sends `{"type": "disabled"}`. How should that flag behave when the route is Claude Mythos Preview?**

Give that route its own branch, because Claude Mythos Preview always thinks and has no off setting. If the router sends thinking type `"disabled"` to it, the Claude API answers with a 400 `invalid_request_error`.

For Claude Mythos Preview, fast mode should drop the `thinking` parameter from the request and set a lower level in `output_config.effort`, for example:

```json
"output_config": {"effort": "low"}
```

Don't substitute `"between_tools"`, since Claude Sonnet 5.5 is the only model that accepts it. Keep in mind that the model still thinks on this route, so a flag that promises no thinking at all can't be honored on Claude Mythos Preview.